**Decision guide: naming a Python MCP server and its tools**

The Python guide in Anthropic's mcp-builder skill (in the anthropics/skills repository) sets rules for two kinds of name in an MCP (Model Context Protocol) server built with FastMCP, the high-level framework in the official MCP Python SDK. The server's name goes into the constructor, and each tool's name goes into the `@mcp.tool` decorator above an async function whose input is a Pydantic model:

```python
mcp = FastMCP("service_mcp")

@mcp.tool(name="tool_name", annotations={...})
async def tool_function(params: InputModel) -> str:
    pass
```

**Is it the server you are naming?** The guide says it must follow the format `{service}_mcp`, lowercase with underscores, as in `github_mcp`, `jira_mcp` or `stripe_mcp`. Then test the candidate against four questions:

- Is it general, rather than tied to specific features?
- Does it describe the service or API being integrated?
- Can it be inferred easily from the task description?
- Is it free of version numbers and dates?

A name that fails one of these does not meet the guide's criteria.

**Is it a tool?** Write the name in snake_case and make it clear and action-oriented. The guide's examples are "search_users", "create_project" and "get_channel_info".

**Could the tool name overlap with another?** To avoid naming conflicts, the guide advises putting the service context into the name. Its three pairs show the change:

| Instead of | Use |
|---|---|
| "send_message" | "slack_send_message" |
| "create_issue" | "github_create_issue" |
| "list_tasks" | "asana_list_tasks" |